**Q: Building an invoice parser. Which field on the Azure bill gives me cost per million tokens for Claude in Microsoft Foundry?**

There isn't one to parse. Claude in Microsoft Foundry bills through the Azure Marketplace in Claude Consumption Units (CCUs), not per million tokens, and your Azure bill carries a single CCU line item.

If your parser will also handle Claude Platform on AWS, expect the same shape there. That platform bills through AWS Marketplace, and the AWS bill likewise shows one CCU line.

A CCU is a unit of measure used solely for Marketplace Platform invoicing. Anthropic still rates the underlying token usage in USD at per-model, per-feature rates and converts the result into CCUs, each worth $0.01 USD.